**Stopping forced tool calls on a self-hosted Managed Agents model**

A self-hosted Claude Managed Agents server sometimes sends a model a request that obliges it to call one particular tool. This happens only when the server runs a `web_search` or `web_fetch` call. For a model that doesn't accept such requests, the operator can turn them off entirely, and the server then forces no tool on it. To do so, find or create the model's entry under `models.settings` in the settings file and give the value `false` to `forced_tool_choice_supported`.